A thread holding an optional finding from Code Review may end up answered and resolved on your GitHub pull request while the branch has no new commit for it. That outcome is expected: optional findings by themselves don't lead to a push. Replying, resolving, and not pushing for those findings alone is the default aim, absent your instructions, of Claude Code's pull request agent, PR Steward.